The first question when making a Claude app eval runnable is whether the repository already contains a runner. If it does, that runner stays, but it must be checked for properties such as resume, backoff, a per-case wall-clock ceiling and a harness-integrity gate before any hillclimb rounds start. If it does not, the Claude API skill supplies a starting point that is copied into the repo and completed by implementing `loadCases`, `runCase` and `gradeCase`. That starting file is `shared/evals/report/runner-scaffold.mjs`.